**Q: As I understand it, CKAN MCP Server is only a dataset search box for Claude. Is that all it does?**

No, search is one of four capabilities. CKAN MCP Server is described in the Claude marketplace as an "MCP server for interacting with CKAN-based open data portals", meaning portals such as dati.gov.it, data.gov and open.canada.ca. According to that listing, its tools cover advanced dataset search with Solr syntax, DataStore queries for tabular data analysis, organization and group exploration, and complete metadata access. Beyond finding datasets, then, the listing says the server can query tabular data, look through a portal's organizations and groups, and read metadata.